**Which changes arrive while the app is running**

An architecture studio opens a new job folder, and the designers need it in Claude Desktop today without interrupting their work. The administrator also wants to turn off the Design and Slides artifact settings.

From Claude Desktop v20.12914.0 (2026-12-31), a folder added to the managed list `allowedWorkspaceFolders` worked without an app restart. A restart is still needed if the folder is read-only, if it is selected by default, or if another changed setting needs one. Removing a folder still needs a restart too.

In the same release, setting `artifactsDesignEnabled` or `artifactsSlidesEnabled` to `false` from a configuration server or the Enterprise Admin Console reached running apps without a restart.

She adds the job folder as writable and not selected by default, pushes the two `false` values from the configuration server, and saves the removal of last year's folder for the evening.